**Stale approving reviews from Claude Approvals**

Claude Approvals posts Claude's approving review on one commit of a GitHub pull request, and GitHub can continue to count the review until it's dismissed. When Approvals evaluates the next push, it normally asks GitHub to dismiss that review, but GitHub can refuse. On branches that require approvals, turn on **Dismiss stale pull request approvals when new commits are pushed** or **Require approval of the most recent reviewable push**.